**I've shipped a couple of SDK integrations before, so my guess is that the Zoom plugin's macOS map for the Video SDK tells you to concentrate on sessions, the media helpers, callbacks and chat. Have I got that right?**

Yes, that matches. The macOS reference map in the `video-sdk` skill of the partner-built Zoom plugin for Claude, found in the GitHub repository anthropics/knowledge-work-plugins, names four API areas to focus on for the Zoom Video SDK on macOS:

1. Session context and lifecycle.
2. Video, audio and share helpers.
3. Delegate/event callback contracts.
4. Chat/command and auxiliary helpers.

Your summary leaves out a few details. The media area includes share helpers alongside video and audio, and the fourth area covers command and auxiliary helpers as well as chat.